**Plugin versions are immutable**

A plugin version in the Plugins API (Claude Enterprise only) has files that never change. For a security review, this means the archive from `GET /v1/organizations/plugins/{plugin_id}/versions/{version}/content` holds the same files each time for a given version ID. A version that was already reviewed can be skipped on later runs. The one exception is a version whose `content_scan`, its scan result, has changed since the review; download that one again.